**Q: What's the standard recovery when Claude Code says a plugin marketplace "is added but ignored"? Do I lose my plugins?**

The message means the marketplace's entry in `~/.claude/plugins/known_marketplaces.json` failed a check, so the marketplace and its plugins stopped loading. Follow the fix in the message, which generally takes three steps:

1. Remove the marketplace in your shell:

   ```shell
   claude plugin marketplace remove <name>
   ```

2. Add it again from a supported source or a local path.
3. Reinstall its plugins, because the remove command uninstalls them.

Some cases differ. A refused name, shown as `(see the debug log)`, is refused again if you re-add it unchanged. A marketplace on a network location can stay there if you declare it under `extraKnownMarketplaces` in user or managed settings.